**Bypass permissions mode**

Bypass permissions (`bypassPermissions`) is the permission mode in Claude Desktop's Code tab that makes Claude Code skip most permission prompts. It is equivalent to `--dangerously-skip-permissions`. Use it only inside sandboxed containers or VMs. It does not remove every check: actions that no mode auto-approves can still be stopped, and so can desktop actions such as deleting a session. Archiving a session, by contrast, runs.